**On bedrock-runtime, where does the compaction beta go? I figured it's a header, given the name.**

It goes in the request body. On Amazon Bedrock (bedrock-runtime), keep-tail compaction is available in beta through the InvokeModel API, and you enable it by sending the `compact-2026-09-04` beta in the body of the InvokeModel request. Keep-tail compaction means that Claude summarizes the older turns of a conversation and you send the most recent turns word for word after the returned summary block. Two requests are involved, the one asking for the summary and the one continuing from it, and both carry the beta. On bedrock-runtime, place it in the body of each.